"Generalize from the feedback" is the first revision principle in skill-creator, a skill in Anthropic's claude-plugins-official repository. It holds that a skill is meant to be used across very many different prompts. Iterating on a few examples helps the work move faster, since the user knows them well and can judge new outputs quickly, but a skill that works only for those examples is useless. For a stubborn issue, the principle suggests that Claude try different metaphors or recommend different patterns of working, which is relatively cheap, in place of fiddly overfitted changes or oppressively constrictive MUSTs.